**New to Claude Code here. My project's `.mcp.json` has several MCP servers, and I only want two of them to connect automatically. Is there a per-server option?**

There is: `enabledMcpjsonServers`. It approves specific servers from project `.mcp.json` files, and Claude Code connects those without asking. The value is an array of server names spelled as they are in `.mcp.json`, and the key is unset by default. This example approves `memory` and `github`:

```json
{
  "enabledMcpjsonServers": ["memory", "github"]
}
```

A name that also appears in `disabledMcpjsonServers` is still rejected. If you haven't accepted the folder's trust dialog, Claude Code ignores this key in the shared `.claude/settings.json`, but honors it from user settings, managed settings and `--settings`.